**Does leaving out `thinking` turn it off on Claude Haiku 5.5?**

*I've never set a `thinking` field in my Messages API calls, so I assumed my requests run without it. Is that still true on Claude Haiku 5.5?*

It isn't. On Claude Haiku 5.5, a request with no `thinking` field runs with adaptive thinking, just like one that sends `thinking: {"type": "adaptive"}`. In that mode the effort setting controls how much the model thinks. Thinking stays on unless you disable it explicitly:

```json
{
  "model": "claude-haiku-5-5",
  "max_tokens": 16000,
  "thinking": { "type": "disabled" },
  "messages": [{ "role": "user", "content": "..." }]
}
```

Code that omits the field should therefore be ready for thinking blocks in responses and for thinking that counts toward `max_tokens`.